An epidemiologist switches among several AI tools depending on the task, and the quality of what he gets back varies from day to day. He also worries that he is starting to accept answers instead of reasoning through them.

The part of Claude Academy's AI Fluency for Scientists course (beta) called "Build good habits for working with AI" suits his case. Its premise is that how you work with an AI affects the result as much as what you ask for. It teaches seven habits, and they apply to any task and any AI tool, so they carry over whichever product he opens. The habits are designed to get better results while keeping him in control: the thinking and the decisions stay his.